**Q: On my Mac I dragged a screenshot into the Claude Code prompt and got "Refusing to read", though nothing touches that file. My coworker on sandboxed Windows gets refusals on every single file. Are we doing something wrong?**

Both cases are resolved by upgrading. Claude Code refuses a read, write or search when it can't confirm a path still leads to the location its permission check approved. For a read refusal on macOS involving a file nothing is rewriting, such as your dragged-in screenshot, move to v2.1.273 or later. For your coworker, if Claude Code runs on Windows inside an AppContainer or restricted-token sandbox and the refusal hits every file, the version to reach is v2.1.265 or later.